**Q: I'm pretty new to this. My MCP client gets a 401 from the server and I just show "connection failed". Is that okay, or is there something I'm meant to do with it?**

There's more to do. The Model Context Protocol (MCP) specification, version 2026-07-28, requires that clients MUST be able to parse `WWW-Authenticate` headers and respond appropriately when an MCP server returns `HTTP 401 Unauthorized`. `WWW-Authenticate` is an HTTP header that can accompany the 401 response, and it may hold information your client needs. A server can place the URL of its Protected Resource Metadata (the document listing its authorization servers) there under `resource_metadata`, and it can add a `scope` parameter too. Read the header, and when `resource_metadata` is present, use that URL to continue discovery.